A Java developer choosing an endpoint for a Claude API feature can sort by a short list. Web search, tool search, strict tool use, programmatic tool calling, the memory tool, generated files, cache diagnostics, Agent Skills and user profiles are all non-beta. Task budgets, context editing and the MCP connector are beta, so in the Java SDK their requests are sent with `client.beta().messages()`. Since the beta and non-beta packages each define a `MessageCreateParams`, the import has to match the client path being called.